**Building objects in `__init__` in the Anthropic Python SDK**

The CLAUDE.md contributor guide of anthropics/anthropic-sdk-python, Anthropic's Python SDK, has a rule titled "Build objects in `__init__`." Logic that only ever builds one object goes in that object's `__init__` method and not in a separate `resolve_*()` function. The rule has one exception: it does not apply when something rebuilds instances elsewhere. The guide states its aim in five words: "Less indirection is the point."